Nothing has landed in storage. An engineer at a freight-quote email assistant sent a batch of bland trial prompts for the first approved shipper, listed the company's bucket, and found the same contents as before. The account manager suggests launching anyway and investigating afterward.

With Enterprise Frontier Safeguards (EFS), when the platform holds the bucket, new objects under `slab/` or `safeguards-data/slab/` are the sign that the setup works. Without them it isn't confirmed, and a platform's first customer shouldn't get real requests before verification.

The engineer should look under both prefixes, then work through Anthropic's checks for the storage in use: one set covers an Amazon S3 bucket and another covers a Cloud Storage bucket. Test requests must carry the customer's user profile ID and go through the workspace with EFS on. Once a first new object appears, real traffic waits another 10 minutes.